**Q: Does `MAX_MCP_OUTPUT_TOKENS` govern every MCP tool in Claude Code? One of mine seems to ignore it.**

It doesn't cover every tool. The environment variable sets the maximum output tokens for MCP tools that don't declare a limit of their own. A server author can declare one by setting `anthropic/maxResultSizeChars` on a tool, in the `_meta` of its `tools/list` entry. For such a tool, Claude Code uses the declared value for text content, no matter what `MAX_MCP_OUTPUT_TOKENS` is set to. If your tool returns text and carries that annotation, this is why the variable appears to do nothing.

Images are handled differently: tools that return image data remain subject to `MAX_MCP_OUTPUT_TOKENS`.